Sofia, a technical writer, lost her terminal window while Claude Code was restructuring a docs site in a separate copy of the repository. She opens a new terminal and isn't sure which folder to be in before bringing the session back.

The copy is a git worktree, and the launch directory affects whether Claude Code re-enters it. The dependable choice is to resume with `--resume` from the main checkout or another directory of the repository:

```bash
claude --resume <session-id>
```

Because Claude Code created her worktree with git under `.claude/worktrees/`, launching from inside the worktree works too, and Claude Code re-enters it. That allowance doesn't extend to every worktree: from inside any other kind, Claude Code re-enters only if it can vouch for the worktree from there.